Aisha is arranging for someone to clear a blocked drain at her elderly father's bungalow in Kent, and she won't be there on the day. She wants to know what vetting stands behind the names that Claude shows her through the Checkatrade plugin, which finds local UK tradespeople from a postcode and a job description.

The plugin's listing in the Claude marketplace claims that every tradesperson is background-checked and rated by real customers, "so you can hire with confidence". That is the listing's own statement about the Checkatrade network. Aisha can also look at the details that Claude returns for her father's postcode: ranked local results with star ratings, review counts, Checkatrade badges and direct profile links, which let her compare trades before she calls one.